Assigning one Claude Tag connector to a Slack workspace or channel can bring more access than that single tool. It happens when the admin chooses a bundle rather than one of the connector's own credentials: the whole bundle is attached there, with all of its other contents. The two kinds of choice share one list, with the connector's credentials at the top and, below them, any bundle from the **Bundles** tab that contains one of its credentials. That list is the **Access** picker in each row under **Assign access** on the connector's page.